**The cloud engineer asks for a UUID**

A Google Cloud engineer creating a Cloud KMS key for Claude's customer-managed encryption keys (CMEK) needs one value from the Claude side: a UUID, given without `org_` in front. A Claude Console user copies it from `https://platform.claude.com/settings/organization`. A claude.ai user opens **Organization settings** and finds it on the **Organization and access** page. The value is the Anthropic organization ID.